**Does the civil element chart give each element a fine-grained numeric score?**

No, it uses four plain labels. The claim-chart skill in Anthropic's claude-for-legal repository rates the strength of each element as `strong`, `moderate`, `weak` or `none`. It says to keep this simple because over-calibrated strength scores are noise, and it points to the `weak` and `none` rows as the ones that matter. Separately from strength, every cell in the chart carries a state, chosen from five values: `supported`, `partial`, `disputed`, `gap` or `needs-discovery`.